`claude_desktop_auto_updates_disabled` is an update type in `ClaudeOrganizationSettingsUpdated` activities from the Claude Compliance API (`GET /v1/compliance/activities`). It records a change to the organization's Claude Desktop "Auto-updates" setting, which determines whether the app downloads and installs new versions on its own. The value runs opposite to the setting's label: true means "Auto-updates" is off, while false or null means it is on. The example shows auto-updates being turned off.

```json
{
  "type": "claude_desktop_auto_updates_disabled",
  "previous_value": null,
  "current_value": true
}
```